**We're putting the Claude apps gateway on our Kubernetes cluster. Does it need a StatefulSet or anything special, and where do config and secrets go?**

Nothing special is needed. The Claude apps gateway is a stateless Linux binary that coordinates through Postgres, so you run it as an ordinary Deployment. Put `gateway.yaml`, the file the gateway reads at boot, in a ConfigMap and mount it. Keep sensitive values in a Kubernetes Secret. The YAML can then refer to a secret in two ways: as an environment variable, or as a mounted file with this syntax:

```
${file:/path/to/secret}
```

For credentials to your cloud platform, prefer the platform's workload identity over static keys.